**The API says one of our spend limits is "50000". Did somebody really set a $50,000 cap?**

Not if you bill in US dollars: that limit is $500.00. In the response of the Claude API's beta List Spend Limits endpoint, `GET /v1/organizations/spend_limits`, `amount` is a non-negative integer written as a decimal string, and it counts the minor unit of the limit's currency. For USD the minor unit is cents, so you divide by 100.

```json
{
  "amount": "50000",
  "currency": "USD"
}
```

Check the `currency` field before converting. It holds the ISO 4217 code of your organization's billing currency and tells you which currency's minor unit `amount` is expressed in. Because `amount` is a string, or null when no numeric cap is configured at that scope, parse it before doing arithmetic.